`auto-play-audio-failed`, `speaking-while-muted` and `current-audio-level-change` are audio events in the Zoom Video SDK for Web. The first fires when the browser blocks audio autoplay, and the second when speaking while muted is detected. Neither has a payload. The third fires when the local audio level changes and passes a numeric `level`.

```typescript
client.on('auto-play-audio-failed', () => {});

client.on('speaking-while-muted', () => {});

client.on('current-audio-level-change', (payload: {
  level: number;
}) => {});
```